**If I list only bash in an OpenShell rule's `binaries`, can programs that bash launches use the same endpoints?**

They can. In NVIDIA OpenShell network policies, a process that is absent from a rule's `binaries` list may still use the rule's endpoints if any of its ancestor processes is listed. Anthropic's claude-quickstarts openshell-policy project found that this held on OpenShell 0.0.116 and holds on 0.1.2, and its ISSUES.md classes the behavior as "Not an issue". The consequence is for whoever writes the rule: listing a shell or an interpreter covers everything it starts. With only `/usr/bin/bash` allowed, for example, a curl running as a child of bash was allowed to reach the host on 0.1.2.